**Matching the current Claude plugin layout**

Bringing the repository into line with the current Claude plugin structure meant arranging it around a manifest at `.claude-plugin/plugin.json`, a `skills/` directory, and an `.mcp.json` file, where bundled MCP (Model Context Protocol) connectors are defined. This alignment is the first entry in the "Unreleased" part of `CHANGELOG.md` for the partner-built Zoom plugin, which helps plan, build and debug Zoom integrations and is kept in the anthropics/knowledge-work-plugins repository on GitHub.